A developer running a customer support agent for an airline wants long chats trimmed before Claude reads them. She dreads keeping two transcripts, one complete for the agent dashboard and one shortened for the model, and writing code to reconcile them.

Context editing on the Claude API makes the second transcript unnecessary. The feature, in beta behind the header `context-management-2025-06-27`, selectively clears content such as old tool results or earlier thinking blocks. The clearing happens on the server: the API applies the edits before the prompt gets to Claude.

Her application goes on storing the whole conversation history, unmodified, and nothing has to be synchronized with the edited version. She only describes the edit in the request, here with the Python SDK:

```python
response = client.beta.messages.create(
    model="claude-opus-5-6",
    max_tokens=4096,
    messages=messages,  # the full stored history
    tools=tools,
    betas=["context-management-2025-06-27"],
    context_management={"edits": [{"type": "clear_tool_uses_20250919"}]},
)
```